Sending Portuguese or Bengali text to Claude takes no activation step: an ordinary request, such as one made with `client.messages.create` in the Python SDK, already works across languages. The reason is that the Messages API keeps multilingual support always on, for every Claude model. What remains for a production application is choosing the response language, which is most reliably stated in the system prompt so that the instruction holds across every turn.